**What `"!pr/authors"` excludes**

The `"!pr/authors"` item in a Claude Approvals `seats` set (the group of people whose approval a rule requires) excludes the known authors. These are the accounts that GitHub names as having written a commit, pushed a commit, or opened the pull request. On a pull request from a fork, Approvals can miss who pushed.

Two kinds of people stay able to approve. One is a person named only in a `Co-authored-by` line. The other is a person whose agent wrote and pushed the commits and opened the pull request under another account.